Months after installing Anthropic's AI Governance plugin from the anthropics/claude-for-legal repository, a legal operations manager wonders whether its list of changing AI laws can still be trusted. That list, the AI Governance Currency Watch (`references/currency-watch.md`), carries its own test. A skill that reads the file is told to check the last-verified date first. If that date is more than 90 days old, the file is to be treated as stale and each entry verified before anyone relies on it.

When the file is stale, the skill is told to say: "The currency watch was last verified [date] — [N] months ago. I'm using it as a checklist of areas to search, not as a source of current status." The file's last-verified date is 2026-05-10, so the manager compares that date, or any later updated one, with today's.